A frontend developer is adding a settings panel to her team's internal dashboard for their Claude environments. Three rows, covering human review and two storage settings, display "[object Object]" because her code treats each setting as plain text.

Her data comes from the Claude API's Get Workspace endpoint (beta), `GET /v1/organizations/workspaces/{workspace_id}`. The returned Workspace includes an `inference_data_privacy` object with `human_review`, `safeguards_storage` and `transcripts_storage`, and each of the three is itself an object holding a `type`:

```json
{
  "inference_data_privacy": {
    "human_review": { "type": "disabled" },
    "safeguards_storage": { "type": "internal" },
    "transcripts_storage": { "type": "internal" }
  }
}
```

The panel has to read one level deeper, for instance `inference_data_privacy.human_review.type`. In this example response, `human_review` has the type `"disabled"`, and both `safeguards_storage` and `transcripts_storage` have the type `"internal"`.